**Q: My agency runs everything in Productive. Is there a way to work with it from Claude instead of opening the app each time?**

Yes. Productive is listed on the Claude marketplace, at claude.com/marketplace/plugins/productive-io, as a connector, meaning a link that gives Claude access to your Productive workspace. The listing sums up its purpose in one line: "Run projects, tasks, time tracking, budgets, and invoicing in your Productive workspace, straight from chat." So the work happens in a conversation with Claude, and it covers five headline areas: projects, tasks, time tracking, budgets and invoicing. The listing page has an "Add to Claude" link, and each user connects with their own Productive login.